Some Claude Code users want their personal settings, session history, and plugins stored somewhere other than the usual home-directory location, which is `~/.claude` (`%USERPROFILE%\.claude` on Windows). Claude Code supports this through an environment variable. Set `CLAUDE_CONFIG_DIR`, and those three kinds of content, meaning settings, history, and plugins, are kept in another directory in place of `~/.claude`.